**How to have Claude build something while you talk**

Claude's voice mode, the spoken two-way conversation in the Claude apps, can take on tasks. You ask Claude to make or update a document, presentation, or spreadsheet, and the conversation continues while the work happens.

**Check your plan and device first.** Tasks in voice mode require a Pro, Max, Ultra, or Team plan. Free and Enterprise plans have voice mode but not voice tasks. The supported places are Claude Mobile, Claude Desktop, the web, and CarPlay. Claude for Apple Watch doesn't support them.

**Steps**

1. Start voice mode in a chat.
2. Say what you need. For example: "I'm meeting a customer tomorrow. Find my notes from our last few calls and make me some slides."
3. Carry on talking while Claude works. Claude tells you about the results as the conversation goes.
4. Open the finished work in that same chat.

**Bringing in your own material.** During a voice conversation Claude can reach the tools you've connected, including Google Docs, Gmail, Slack, and Google Calendar, so you can also have it summarize a thread, go through your email, or look at your calendar before the meeting. These tools behave as they do when you type, and your plan sets how many you can connect: more than one on paid plans, a single tool on Free. Expect a short delay when several tools are used at once, and keep in mind that not every result can appear on screen in voice mode.

**Watch your usage.** Tasks count toward your usage limits, so you may hit those limits sooner than you would in a regular voice conversation.